Being able to start an agent session in a workspace is no sign that the session gets Zero Data Retention (ZDR). For Anthropic's Claude Managed Agents service, session data, prompts and responses among it, is stored by Anthropic, so sessions are ineligible for ZDR. This remains true in workspaces on Enterprise Frontier Safeguards (EFS), which is in beta. Only some EFS workspaces can run sessions, and session data lies beyond what EFS covers.